`law-student/` is the folder in the working directory where the law-student plugin from Anthropic's claude-for-legal repository keeps its working files. Two of its subfolders hold flashcards and exam forecasts:

```
law-student/
├── flashcards/
│   └── [subject]/cards.md             # per-subject flashcard decks
└── exam-forecasts/
    └── [class]/
        └── forecast-[YYYY-MM-DD].md   # versioned forecasts
```

Flashcard decks are stored per subject in a `cards.md` file. Exam forecasts are grouped by class and versioned, with a date in each file name.